Asking for the latest version of Anthropic's presentation skill from Go means filling in a type, an id and a version. The id `"pptx"` is assigned directly, but `"latest"` passes through the `anthropic.String` helper. The struct that holds these values in the Anthropic Go SDK is `anthropic.SkillParams`, and a Messages API request takes a slice of them as its Agent Skills.

```go
skills := []anthropic.SkillParams{
    {
        Type:    anthropic.SkillParamsTypeAnthropic,
        SkillID: "pptx",                     // plain string
        Version: anthropic.String("latest"), // wrapped
    },
}
```